A Python script turns hiking-trail reports into short condition notices, and a tourism board's proxy in its path recognizes only `X-Api-Key`. The developer wants one fix that also covers retried requests.

The Anthropic Python SDK 2.0.0 (API version `2026-10-21`) puts the key in `Authorization: Bearer <key>`. An `auth` function on the HTTP client suits the job because it runs on each request the client sends, retries included:

```python
import httpx2
from anthropic import Anthropic, DefaultHttpxClient


def send_x_api_key(request: httpx2.Request) -> httpx2.Request:
    if request.headers.get("Authorization") == f"Bearer {api_key}":
        del request.headers["Authorization"]
        request.headers["X-Api-Key"] = api_key
    return request


client = Anthropic(api_key=api_key, http_client=DefaultHttpxClient(auth=send_x_api_key))
```

The function swaps the headers only when `Authorization` holds this key, and it returns the request in both cases. If the script later moves to `AsyncAnthropic`, the same function works with `http_client=DefaultAsyncHttpxClient(auth=send_x_api_key)`.